Months of work on coral bleaching live in a chat that Anselm brought over from the standalone Claude Science desktop app, which has closed. He now wants that chat to run on his department's server.

The server is connected with remote control, Claude Science's HTTPS connection for servers, lab machines, and clusters. In a chat moved from the old app, Anselm asks Claude for the machine by name and then selects **Allow**.

He should think before doing so. In most moved chats, the remote machine replaces his own computer, and there is no way to switch back. If he wants both his computer and the server available, he starts a new chat in the same project instead. A new chat in that project is also the fix when the machine doesn't connect in the moved chat.